While an agent runs scripts on her Windows desktop, a QA tester sees a window pop up from a command that is supposed to be confined. She suspects that something escaped.

Under the experimental MXC backend of the Anthropic Sandbox Runtime (srt), this is a documented limitation: sandboxed programs can open windows on the desktop. UI is on for every command. With UI off, any program that loads `user32` or `gdi32` fails at startup with `0xC0000142`, and that group includes PowerShell, git, node and most other tools.

Two related abilities remain closed even with UI on. Clipboard access stays blocked, and so does input injection. The tester can therefore treat the window as expected behavior for `windows.backend: 'mxc'`, since the program can show itself on screen without gaining either of those.